To keep members connected to an MCP server that they reach through an MCP tunnel in Claude Enterprise, have Claude ask for `offline_access` at sign-in whenever the authorization server's metadata lists that scope. It sits next to the other scopes in one space-separated value, for example `openid docs:read docs:write offline_access`. The Owner who adds the connector types that value into the **Requested scopes** field of the Tunnel OAuth configuration.